# Federated senders on AWS and Google Cloud

When an organization reads a flagged message through the Safety Cases API, which is in beta, the response includes an `actor` field. Anthropic records a maximum of one sender per message there, and leaves the field `null` if it recorded nobody.

On the two cloud platforms, the sender takes the form of a `federated_actor`. This holds for Claude Platform on AWS, where it names the AWS caller, and for Claude Models on Google Cloud (Anthropic managed), where it names the Google Cloud caller. Both versions have a `subject`, the caller's identifier. They differ in what `provider` adds.

On Google Cloud, `provider.project_number` supplies the project's number.

On AWS, `provider.signed_principal` supplies the ARN of the IAM principal, and AWS signs that value. The `subject` deserves more care. If it is the ARN of a role session, the session name inside it might have been chosen by the caller. An investigator who sees a colleague's name in that position should remember that the caller could have picked the text.

Finding the person who wrote the prompt is a separate step, and it relies on the organization's own logs of message IDs. The investigator takes the flagged message's ID and looks up who was responsible for it in those logs.

Software that handles these records should not assume that the list of sender types is final. Anthropic can add `actor` types, and it can add types for `read_reason` (such as `safeguards_review`) and `content_unavailable_reason` as well. Code should accept a type that it doesn't recognize.